The Argo CD Application for a new Claude Enterprise MCP tunnel stack install takes the install's own name, such as `mcp-tunnel-3`, and its namespace uses that name as well. Docker Compose puts the name somewhere else, on the deployment directory that holds `docker-compose.yaml`, because Compose names a project after its directory. A separate name is needed when an install called `mcp-tunnel` already exists, since reusing that name can replace the running stack.